**Quick lookup result got delayed four minutes by my wait handling**

*My code pauses whenever it sees a `wait` tool call. Last run, one response had `wait` plus a file lookup, and Claude didn't see the lookup until the tests finished. Async tools, Claude Messages API. What should I change?*

Hold the wait call only when it's the only call in the response. Holding means leaving the call unanswered until a running call finishes, and doing that here delays the other tool's first result, which is what happened to your lookup.

Anthropic's example Python async tool loop answers every call right away when `wait` arrives together with another tool. Any late results that are ready go in that message too. The loop holds only when Claude calls `wait` alone while a call is running.